De novo binder designs whose interface predicted aligned error fell under 10 succeeded in experiments at sharply higher rates, according to Bennett et al. in Nature Communications (2023). Their setup was AlphaFold2 (AF2) supplied with a target template and an initial guess, and the cut-off of 10 is calibrated for that initial-guess method. PAE numbers from other structure predictors lack the same calibration, a caveat recorded in the thresholds reference of the binder-gauntlet skill (anthropics/life-sciences). The metric behind this conventional pass mark is called pAE_interaction.